OAuth 2.0 Protected Resource Metadata, defined in RFC 9728, is the standard that Model Context Protocol (MCP) servers use to tell clients where their authorization servers are located. Under the 2026-07-28 MCP specification, servers MUST implement it. The metadata document a server returns MUST contain the `authorization_servers` field, and that field MUST hold at least one authorization server. The MCP specification leaves the specific use of the field to RFC 9728, which implementers consult for details.